**Q: Our client's money sits at a custodian. When I run the portfolio review in Claude for Financial Advisors, will the custodian data show the whole household?**

Not by itself. The `portfolio-rebalance-review` skill in Anthropic's Claude for Financial Advisors plugin treats a custodian as a system that knows accounts and their owners but has no notion of households. Before pulling anything else, Claude is told to find the household's accounts by following the plugin's rule file `partials/rules/account-only-systems.md`. Two labeling rules then apply to what comes back. Claude must show each figure's as-of date, and beside every household total it must say that the total covers the custodian's accounts only. A household with accounts elsewhere gets partial totals from the custodian.